# Design note: from pilot to fleet with Claude Desktop on 3P

**Goal.** Prove a configuration for Claude Desktop on third-party (3P), the standard app switched to third-party inference mode, on one device before distributing it.

**Phase 1: pilot.** Single-machine setup configures one device directly in the app. It is intended for evaluations, pilots and organizations that don't use MDM. The tester fills in provider, endpoint and credential values in the **Configure Third-Party Inference…** window, clicks **Apply Changes**, and then clicks **Save & Restart**. The relaunched app's sign-in screen offers to start in Claude Desktop on 3P with those values. Setup guides exist for the Claude API, Microsoft Foundry, an LLM gateway, Amazon Bedrock, Amazon Bedrock Mantle, Claude Platform on AWS, Google Cloud's Agent Platform, and Claude Models on Google Cloud (Anthropic managed).

**Phase 2: deliver the configuration.** A working configuration moves to the fleet through the chosen delivery model.

- With MDM, export the tested configuration as the profile to deploy.
- With a bootstrap server (an HTTPS endpoint that returns each user's configuration at sign-in) and no MDM, the administrator can hand out a small file containing only the bootstrap keys. Users load it through **Import configuration** in the same window, and the server provides the rest after sign-in.

**Phase 3: deliver the app on Windows through Intune.** The update policy decides how the `.msix` package is deployed.

- When auto-update stays enabled, use a Win32 app with Anthropic's install and detection scripts (https://downloads.claude.ai/releases/enterprise/intune/Claude-Intune-README.md), and set **Install behavior** to **System**.
- When `disableAutoUpdates` turns auto-update off, use a line-of-business app in device context and assign it to a device group.

On the MDM and bootstrap paths, deploy the configuration before the app, so that users land in the third-party deployment on first launch.